**Worked example: a read-only inventory of a Claude Tag bundle**

An administrator wants to see which domains and targets are attached to one Claude Tag bundle, then examine a single target, without changing anything. Domains and targets are two collections nested under a bundle. The Anthropic TypeScript SDK reaches them through beta methods below `client.beta.organization.claudeTag.bundles`, and the job needs three GET requests.

```ts
// params stands for the parameters of each call
const domains = await client.beta.organization.claudeTag.bundles.domains.list(bundleID, { ...params });
const targets = await client.beta.organization.claudeTag.bundles.targets.list(bundleID, { ...params });
const target = await client.beta.organization.claudeTag.bundles.targets.retrieve(targetID, { ...params });
```

The first line asks for the bundle's domains. Its endpoint is GET /v1/organizations/claude_tag/bundles/{bundle_id}/domains, and the `domains` variable holds a `BetaClaudeTagBundleDomainsPageCursor`.

The second line does the same for targets. Only the last path segment differs, giving GET /v1/organizations/claude_tag/bundles/{bundle_id}/targets, and the value that comes back is a `BetaClaudeTagBundleTargetsPageCursor`.

With the third line the script narrows its view to one item, so the argument switches from `bundleID` to `targetID`. The SDK requests GET /v1/organizations/claude_tag/bundles/{bundle_id}/targets/{target_id} and produces a `BetaClaudeTagBundleTarget`.

The type names show which kind of call produced each value. Both `list` results use the plural noun and end in `PageCursor`, while the `retrieve` result uses the singular noun with no suffix. Each collection has its own page type, so `domains` and `targets` are typed differently even though the two calls have the same shape.